**monday.com's lesson "Build on what already works"**

"Build on what already works" is the last of five lessons that monday.com's team shared about its agent-first rebuild. The company has always described itself as the place where people team up to drive business outcomes, and the rebuild extends that promise to a new kind of team member. According to the team, people still come to monday to achieve their goals, and the difference is that some teammates working alongside them are now agents.